**`input_required` and `tasks/update` for modern MCP tasks**

`input_required` is the state a modern-era MCP task (revision 2026-07-28) enters when it needs more information. The MCP Inspector then presents the task's embedded elicitation in the pending-request modal, which is the dialog the web client opens whenever a request is waiting on you. When you answer, the Inspector sends `tasks/update` with your answer in `inputResponses`, and the task completes on the next poll.